**Default Workspace and Legacy ZDR under EFS**

*All our traffic runs through the Default Workspace, plus one workspace on Legacy ZDR. Can either be converted to EFS?*

Neither can. On Claude Platform, Enterprise Frontier Safeguards (EFS) can't be turned on for the Default Workspace, and it can't be turned on for a workspace on Legacy zero data retention (Legacy ZDR). For the Legacy ZDR case, create a new workspace instead. A workspace that is linked to one customer is a third special case, governed by separate rules for linked workspaces. Any other existing workspace can have EFS turned on, though one that carries traffic needs its customers' user profiles approved first.